A developer at a real-estate listings company is designing a job that checks Claude Platform Activity Feed events for tampering. She needs to know which events the job should select and how far back it can look.

The Access Transparency transparency log, in beta on the Compliance API, defines the scope. It is an append-only, cryptographically signed record of Access Transparency events, and those come in two types: `anthropic_access` and `cmek_preserve`. Every event of these types that is recorded for her organization after the log's creation gets appended to it. The log itself is created when the first Access Transparency event is recorded after Access Transparency is enabled. Her job should therefore pick out `anthropic_access` and `cmek_preserve` events from the feed and verify those, with the log's creation marking where the appending guarantee begins.